**Q: When I use Record a skill in Claude Cowork, does narrating out loud actually help, or is the screen all that counts? My guess is that talking gives Claude more to go on.**

Your guess is right. Record a skill is the Claude Cowork feature that captures your screen while you walk Claude through a task, then turns the recording into a skill Claude can run again. If you talk during the recording, Claude gets extra context on two things: what you're doing and why you're doing it. Explaining the reason behind a step as you perform it therefore gives Claude information in addition to the screen recording itself.